**Q: Restoring a self-hosted Claude Managed Agents database. How do I know which agents to pause again afterward?**

Record them before the restore. As an administrator, call this endpoint on your server and read every page of results:

```
GET /v1/agents?include_archived=true
```

Note each agent whose `status.type` is `pausing` or `paused`. Both states count. On Kubernetes, read the list a second time just before you stop the servers.

If no server is running, start the new release's servers first, and only the servers, so that you can read the list. Should they fail to start, you have to wait and read it after the restore, when it lacks the pauses that came after the backup.